**97 minutes per week**

Ninety-seven minutes a week is the headline number in one of Anthropic's customer case studies. It is the time that the average user saved, by Anthropic's account, through AI features that summarize conversations and recap messages. Those features are powered by Claude models and belong to Slack, the Salesforce company that works with Anthropic as a key AI collaborator.